**Annotated claims: scale and results reported in Powered by Claude listings**

Businesses in the Powered by Claude directory on claude.com describe their own products, and some add figures or statements about their customers. These belong to the companies' listings and should be cited that way.

1. **"Over 50 million users" and 700,000 a day (Gamma).** Gamma is an AI design partner for creating presentations, websites, social media and documents. Its listing says those users create 700,000 presentations and assets daily, so the daily count covers assets as well as presentations.

2. **Over 67,000 repositories and 20% (Ellipsis).** Ellipsis reviews code, fixes bugs, tracks engineering productivity and automates workflows. The first number is where it claims to be installed. The second is its claimed average gain in engineering velocity.

3. **Half the review time, half the bugs (CodeRabbit).** CodeRabbit, an AI code review platform, claims that its context-aware, automated reviews cut both review time and bugs in half.

4. **Global law firms and Fortune 500 enterprises (Harvey).** Harvey names kinds of customers without counting them. It is domain-specific AI for legal and professional services, used to streamline contract analysis, due diligence, compliance and litigation workflows.

Greptile, a third code review tool beside CodeRabbit and Ellipsis, offers a contrast because its listing gives no figure. It is described by function: code review and repository analysis that help developers understand large codebases through intelligent code search and analysis.